**Too many approval prompts during one routine**

Every Friday, Olu runs his changelog routine in Claude Code and approves the same handful of tool calls one after another. He would like that routine to proceed without the clicking, while other work keeps its usual checks.

The routine is a skill, a `SKILL.md` file of instructions, so the `allowed-tools` frontmatter field fits. Invoking a skill that defines `allowed-tools` gives Claude temporary access to the listed tools without per-use approval. Olu lists only the tools the changelog needs. His permission settings continue to govern baseline approval behavior for every tool he didn't list.

One exception applies to skills delivered by an MCP (Model Context Protocol) server: Claude Code ignores `allowed-tools` in those skills, so the field grants nothing there.